The Apollo.io connector for Claude works with email sequences that already exist in Apollo, a B2B sales engagement platform. It adds contacts to those existing sequences with the user's confirmation. It also tracks three things by sequence, according to its Claude marketplace listing: sent emails, opens, and replies.